"Built for university rigor" is the phrase Anthropic uses on its higher education page to describe Claude. The company gives two examples of the work it means: synthesizing sources for a literature review and working through a problem. In such work, Anthropic says, Claude engages with complexity without simplifying it away. It also says that Claude pushes back, asks follow-up questions, and helps users develop arguments they couldn't have reached alone.